Claude Code's native installer, not the `allow-scripts` npm setting, is the right npm 12 fix in two situations. One is a local install in `~/.claude/local`. The other is when your `package.json` scripts call `npm install` and you run them with pnpm 9, pnpm 10, Yarn 1 or another tool that passes them this setting. On npm 12.1 and later, those installs can fail with `EALLOWSCRIPTS` once `allow-scripts` is saved. The setting is meant for global npm installs whose postinstall step npm 12 skipped.